**Q: If my exports only partly overlap in time, I get to decide what happens rather than Claude trimming the dates itself, correct?**

Correct. When the date windows overlap only in part, the data-consolidate skill in Claude for Manufacturing has Claude state the overlap in dates and offer exactly two choices, named as such. The skill's own example reads: *(1) narrow the join to the overlap, 2026-08-01 to 2026-08-31, or (2) wait for the next export and re-run.* Claude is never to offer just one option or narrow silently, because announcing "I've scoped every total to August" would be a decision you did not make. Whichever option you pick, every total is labelled as scoped to that window.